Composer, the AI agent that Vapi offers for building voice agents through natural language, divides its work between Claude and Vapi's own engineering. Claude provides the intelligence layer. Vapi's team built everything else, which includes the architecture, the observability, and the fallback logic between two routes to Claude: the direct Anthropic API and Amazon Bedrock.